A real estate brokerage on Claude Enterprise labels each claude.ai project with its branch, under the tag key `branch_office`. Its developer has an example request built around `cost_code` and isn't sure which words are placeholders.

In the Usage and Cost Analytics API's `group_by` parameter, `claude_project_id` groups rows by claude.ai project, and `tags.claude_project[cost_code]` groups them by the value of a project tag, the key-value label on a project. Only the key in brackets changes. `claude_project` stays exactly as written. With the Python SDK:

```python
client = anthropic.Anthropic()

rows = client.beta.organization.analytics.cost.list(
    starting_at="2026-11-01T00:00:00Z",
    ending_at="2026-12-01T00:00:00Z",
    group_by=["claude_project_id", "tags.claude_project[branch_office]"],
    limit=1000,
)
```

Either value works alone, or both together as shown. Reports by project and project tag are in beta (header `analytics-usage-cost-2026-08-24`) and available only to Claude Enterprise organizations.